With a self-hosted sandbox, Claude Managed Agents (beta) tools execute through a worker, a program on your infrastructure, and its upkeep is yours. You operate the worker hosts, harden them, set their network limits, and look after the environment key used for worker authentication. On Claude Platform on AWS and Claude Models on Google Cloud (Anthropic managed), platform credentials take the place of that key. You also manage the sandbox lifecycle and the mounting of files and GitHub repositories, and network reach follows your own network policy.